**Q: Claude just picked up on something from a chat I had last week. I thought chats were separate. Can I switch that off? My company uses a third-party deployment.**

Claude Desktop v19.56994.1 (December 22, 2026) added search of earlier chats in third-party (3P) deployments: Claude reads an earlier chat when you refer to it. You can turn this off yourself with "Search and reference chats" in Settings.

With that release, admins could also add two entries to the `disabledBuiltinTools` setting:

```
mcp__session_info__list_sessions
mcp__session_info__read_transcript
```

That admin route had a side effect, because it turned off projects' main chats too.